A calendar reminder at a smart-home device maker reads "update the pasted signing keys in Terraform." Someone had copied the CI provider's keys straight into the configuration that connects the pipeline to the Claude API.

Those keys sit in the `jwks` attribute of a federation issuer, the Workload Identity Federation resource representing the service that mints identity tokens. Inline keys there rotate only when somebody changes the configuration, which is why they're best avoided. The recommended setup lets the issuer find its signing keys through OIDC discovery.

In Anthropic's Terraform provider, a GitHub Actions issuer that uses discovery needs a name and the issuer URL, with no inline keys:

```hcl
resource "anthropic_federation_issuer" "github" {
  name       = "github-actions"
  issuer_url = "https://token.actions.githubusercontent.com"
}
```